Noor runs a small bike-rental shop and has hired a developer to connect her booking system to an AI assistant. She wants each lookup to come back with a readable sentence for the assistant, a photo of the bike, and clean data her own software can process.

The Model Context Protocol (MCP), in specification version 2026-07-28, lets a server expose tools that a language model can call, and a tool's result has room for all of this. Unstructured content goes in the `content` field, which can hold several items of different types, so a text item and an image item can sit side by side. Structured content goes in a separate field, `structuredContent`, as a JSON value. The developer places the sentence and the photo in `content` and the machine-readable booking record in `structuredContent`.